**Channel instructions and untagged messages**

**Channel instructions**, the standing guidance field on a Slack channel's Configure page in Claude Tag, should cover when to stay out as well as what to say. Claude Tag reads the channel's untagged messages, meaning posts without an `@Claude` mention, and replies to some of them on its own. Triage guidance in the field should therefore name the cases to leave alone as explicitly as it gives the answers.